Adaptive thinking is the mode in which a Claude model decides for itself how much to think. Claude Sonnet 5 has it on by default, and developers steer the depth of thinking with the `effort` parameter. Adaptive thinking is distinct from extended thinking, which is the manual mode built around `budget_tokens` and found on earlier Claude models.